Every night, a scheduled job has Claude summarize open tickets from a hotel group's maintenance system, a remote server protected by OAuth. While designing the job, the developer assumes the API will handle signing in and will keep the credentials fresh.

That work stays with the application. The MCP connector (beta) lets a Messages API request call tools on remote Model Context Protocol servers, and for authentication it takes a finished access token in the server definition's `authorization_token` field. The developer completes the OAuth flow first, calls the API second, and refreshes the token as needed. In Python, where `token` holds a current access token from the job's own OAuth code:

```python
response = client.beta.messages.create(
    model="claude-opus-5-6",
    max_tokens=1024,
    betas=["mcp-client-2026-11-21"],
    mcp_servers=[{
        "type": "url",
        "url": "https://mcp.example1.com/sse",
        "name": "maintenance",
        "authorization_token": token,
    }],
    tools=[{"type": "mcp_toolset", "mcp_server_name": "maintenance"}],
    messages=[{"role": "user", "content": "Summarize open tickets."}],
)
```